**Team memo: retiring the advisor on our triage and release-notes agents**

Two of our Claude Managed Agents (beta) agents consult an advisor model mid-turn, and we have decided that neither task needs it.

**What we have been paying.** Each consultation is billed at the rates of the advisor model. Its tokens are reported in the usage of the advisor thread and are already included in the session's totals. We looked for a caching setting to tune and there is none, because advisor-side prompt caching happens automatically.

**Triage agent (`multiagent_20261001`).** Deleting the `advisor` line from our config and pushing an update would change nothing, since an update without `advisor` keeps the existing one. The update has to say so outright:

```python
multiagent={"type": "multiagent_20261001", "advisor": {"type": "disabled"}}
```

**Release-notes agent (`coordinator`).** This agent still uses the older type, where the advisor is one entry in the `agents` list beside our changelog reader. We resend the `multiagent` block with the `coordinator` type unchanged, keep the reader's entry and drop the advisor's. Had the advisor been the sole entry, `"multiagent": null` would have been the update instead.

**Please do not copy the triage block to the release-notes agent.** It would change that agent's multiagent type, which replaces the block as a whole. The `agents` list would disappear along with the reader, and both `subagents` and `workflows` would fall to their defaults, meaning on. Moving that agent to the newer type is a separate piece of work.